**Question:** Classic side panel user. It took me several messages of back-and-forth to get a workflow right in Claude in Chrome. Do I have to rewrite it all as one prompt to reuse it?

**Answer:** You don't. In the classic side panel, click "Convert to task" in the conversation header, and the workflow you completed over those messages is saved as a repeatable shortcut. There's a separate option for when a single well-crafted prompt did the job: hover over the prompt you already sent, and an icon appears that saves it directly as a shortcut. Use "Convert to task" for your multi-message workflow and the hover icon for one prompt. Both are features of the classic side panel.